# Annotated listing: a Python worker that handles shutdown signals

This program runs a self-hosted worker for Claude Managed Agents (beta) with the Python SDK. It syncs memory stores at most once every 10 seconds and records deletions in the log without applying them.

```python
import asyncio
import contextlib
import os
import signal
from anthropic import AsyncAnthropic
from anthropic.lib.environments import EnvironmentWorker


async def main() -> None:
    environment_key = os.environ["ANTHROPIC_ENVIRONMENT_KEY"]
    environment_id = os.environ["ANTHROPIC_ENVIRONMENT_ID"]
    async with AsyncAnthropic(auth_token=environment_key) as client:
        worker = EnvironmentWorker(
            client,
            environment_id=environment_id,
            environment_key=environment_key,
            workdir="/workspace",
            memory_sync_interval=10,  # seconds
            memory_sync_deletions="log_only",
        )
        task = asyncio.create_task(worker.run())
        loop = asyncio.get_running_loop()
        for signum in (signal.SIGINT, signal.SIGTERM):
            loop.add_signal_handler(signum, task.cancel)
        with contextlib.suppress(asyncio.CancelledError):
            await task


asyncio.run(main())
```

**Credentials.** The environment key appears twice, once as the client's `auth_token` and once as the worker's `environment_key`.

**Working directory.** `/workspace` has to exist before the worker starts.

**Memory arguments.** `memory_sync_interval` and `memory_sync_deletions` are the two options that control memory behavior. Pass them at every place a worker is constructed, webhook handlers included. The `ant` CLI worker cannot reproduce this configuration, since it always uses the defaults.

**Deletion mode.** With `"log_only"`, the worker runs the checks of the default `"enabled"` mode, which deletes a memory from the store once a later sync confirms its file is still absent, and reports what it would have removed. A third value, `"disabled"`, never deletes. Uploads and downloads behave the same under all three.

**Signal handlers.** `SIGINT` or `SIGTERM` cancels the task running `worker.run()`. How a worker ends matters for memory. One that stops gracefully mid-session uploads new and changed files and removes the store directories, but it sends no deletions, so memories the agent deleted stay in the store unless an earlier sync removed them. Stopping the session's work item has the same effect. One that is killed skips teardown, loses unsynced edits and leaves the directories behind.